**Q: A colleague's Claude Science desktop app told her to update, and Claude stopped answering. I'm the admin. Can I lower the required version somewhere in settings?**

A: You can't, because admins don't configure it. Anthropic may set a minimum supported version of the Claude Science desktop app, and that floor is set by Anthropic. When a member's installed version falls below it, the app tells the member to update Claude Science, and Claude doesn't reply until the member updates.

The date also matters here. The standalone app has closed, and access ended on December 16, 2026 (January 8, 2027 for Enterprise). Claude Science is now in Claude, and saved work can be added at claude.ai/move-claude-science.